**Which of my tools will actually suffer from input buffering on the Claude API? I have a city lookup, a code editor and a report uploader.**

The code editor and the report uploader. When you stream a request, the Claude API by default buffers and validates every tool-input parameter before sending any of it. For your city lookup the argument is something like `{"location": "Paris"}`, so the buffering is invisible. Tools that take a file body, a code block or a document are different: the entire parameter must be generated before the first piece streams, and a 20K-token parameter leaves the stream silent for minutes. Adding `eager_input_streaming: true` to a user-defined tool turns the buffering off for it, provided your client can handle invalid JSON.